**Q: Is it safe to assume every Claude SDK's tool runner has a "run it all, give me one message" method? I'm writing a wrapper on that assumption.**

No, Java and Ruby break that assumption. The tool runner is the beta helper that loops through Claude's tool calls for you, and those two SDKs finish the loop in their own way.

Java has nothing like Python's `until_done()`. You iterate the `BetaToolRunner` until it runs out and hold on to the last `BetaMessage`:

```java
BetaMessage finalMessage = null;
for (BetaMessage message : runner) {
    finalMessage = message;
}
```

Ruby does have a method, but `run_until_finished` returns all of the messages rather than a single final one:

```ruby
all_messages = runner.run_until_finished
```

Python, TypeScript, C#, Go and PHP each return the final message directly, so your wrapper needs special handling only for Java and Ruby.